Older releases of the Claude Enterprise MCP tunnel are signed as well, so values read from the registry could belong to an earlier release and still verify successfully. For that reason the chart version and the three `sha256:` digests should come from the MCP tunnel releases page. Should the signing identity ever change, that same page is where to find the replacement value for `--certificate-identity-regexp`.